A graduate student planning her thesis chapters would like to sketch them visually with Claude, and her budget has no room for another subscription. Her question is whether she has to pay for a diagramming account first. For the Whimsical plugin in the Claude marketplace, a paid Whimsical account is not needed. The listing says: "Connect with your Whimsical account. A free account is supported." A Whimsical account is what the plugin connects to, and whatever she creates is saved in her Whimsical workspace. She can use a free Whimsical account, choose "Add to Claude" on the plugin's marketplace page, connect the account, and then ask Claude for a mind map of her chapters.